**Q: Am I right that Astronomer Data Agents can trace lineage down to individual columns, and in both directions?**

That's right. The Astronomer Data Agents plugin for Claude traces data lineage upstream, toward where a table's data originates, and downstream, toward what depends on it. Its marketplace listing states that this includes column-level lineage. The plugin also profiles tables, and the profiling comes with data quality scoring. Two of the listing's suggested prompts show these features: "Trace where the orders_fact table gets its data from" for lineage, and "Profile the customers table and check data quality" for profiling.